Skill loading in the Claude Messages API has four stages for the Agent Skills (folders of instructions, scripts and resources) that a request specifies in `container`:

1. Metadata discovery: the system prompt gives Claude each Skill's name and description.
2. File loading: the Skill's files are copied into the code execution container.
3. Automatic use: Claude loads and uses a Skill when it is relevant to the request.
4. Composition: several Skills work together on complex workflows.